**Q: Does chartkit have anything for preparing data, or only for styling?**

It has three small data helpers. The graphing skill in Anthropic's claude-tag-data-viz plugin lists `zero_fill_days(pairs)`, `rolling_mean(values, w)` and `log_floor(values)`, and says to use them only when they fit. `zero_fill_days` fills missing calendar days with zero, and it should be skipped when the gaps come from sparse sampling rather than an absence of events. `rolling_mean` is a trailing average whose early points average whatever exists so far. `log_floor` gives a lower bound one decade down for log scales, where bars equal to the axis minimum would get zero height.